Two colleagues share the job of checking a payroll system's rules. Lena runs Claude Code with the early-access live pane, while Sam has not turned it on. They need their verdicts in one place without one erasing the other's.

The code-modernization plugin gives Sam its own command, which works without the pane:

```
/code-modernization:modernize-review <system> [flagged|p0|all]
```

It asks the same questions as the pane's review deck, but in pop-ups, and it can keep a reviewer's own words as a `note`. It writes the same two files the deck writes, `RULE_REVIEWS.json` and `RULE_REVIEWS.md`.

Lena's deck, opened with `/modernize-review-pane`, respects those entries. It shows Sam's note on the rule card and keeps the note when she records a new verdict. It also reads the file again before it writes, so whatever the command recorded in the meantime is not lost.